**Seeing a cloud task's configuration and past runs together**

To check which prompt a Claude Code cloud scheduled task uses, which repositories and connectors it has, what schedule it follows, which API tokens and GitHub triggers can start it, and which runs have already happened, click the task's entry in your list of scheduled tasks. That opens its detail page, where all of this appears in one place. The feature was previously named routines and is still in research preview.